**Why subagents can have a different cache lifetime**

A Claude Agent SDK agent's main turns and its subagents do not have to keep cached prompts for the same length of time. Requests that Claude Code makes outside the main conversation, subagents among them, follow their own time-to-live (TTL) control, such as the `CLAUDE_CODE_SUBAGENT_PROMPT_CACHE_TTL` environment variable. Helpers that Claude Code runs inline with your turns are grouped with those turns. That group of your turns plus inline helpers is called the main conversation TTL bucket.